**Q: For runbooks in the freeform breakout of the Agent SDK workshop, can I write the procedure as one long text field?**

The expected shape breaks the procedure up: `steps` is an array of strings. In Anthropic's Agent SDK workshop (anthropics/agent-sdk-workshop), the freeform breakout's `ops` tool category uses `runbooks.json`, which looks like this:

```json
[{"id": "RB-...", "title": "...", "summary": "...", "steps": ["...", "..."]}]
```

Give each runbook an `id` beginning with `RB-`, a `title` and a `summary`, and then list the procedure as separate strings under `steps`. The file goes in `02-breakouts/freeform/data`, along with the two other `ops` files, `services.json` and `alerts.json`.